A travel-booking assistant starts a slow fare search, lets Claude keep chatting, and delivers the fares several messages later. One day the request carrying the fares fails with a message containing `` `tool_result` blocks must come before other content ``. The developer had put the traveler's newest comment at the top of that turn.

This is an ordering error from the Claude Messages API for requests that use async tools, meaning requests with the wait tool, a running result, or a late result. An async call is answered first with `status: "running"`. A late result is a `tool_result` block sent for that call after a further response from Claude. The error appears when other content, such as text or an image, comes before a late result. Here the traveler's comment is that content. Placing the fare result ahead of the comment removes the cause.